The deployment type matters on Microsoft Foundry when a system message's `output_config` sets effort: Claude Fable models, Claude Mythos models and Claude Opus 5.6 must be Hosted on Anthropic. Claude Platform on AWS draws a different line and leaves out the Mythos models entirely. On Vertex AI and the Claude API, sending the header value `mid-conversation-output-config-2026-07-01` is enough for any organization. These rules apply to the beta feature per-message `effort`.